# Decision guide: finding the right notebook in Anthropic API fundamentals

Anthropic's repository anthropics/courses on GitHub includes a course named "Anthropic API fundamentals". The course teaches the basics of using Claude models and the Anthropic SDK (software development kit), and it does so through six notebook tutorials. A learner can match a question to a notebook by topic.

| If the question is about... | The notebook to open is... |
|---|---|
| obtaining credentials and sending a simple request | Getting an API key and making simple requests |
| the messages format | Working with the messages format |
| how Claude models differ in capability and performance | Comparing capabilities and performance of the Claude model family |
| the parameters of a model | Understanding model parameters |
| responses that are streamed | Working with streaming responses |
| prompting with vision | Vision prompting |

The rows follow the order in which the course lists its notebooks, so the list opens with API keys and simple requests and closes with vision prompting.

## When another course fits better

Some questions belong to the other four courses in anthropics/courses, which Anthropic suggests taking after Anthropic API fundamentals. Key prompting techniques are covered step by step in the Prompt engineering interactive tutorial. Real world prompting shows how to incorporate those techniques into complex, real world prompts. Someone who wants to measure prompt quality can turn to Prompt evaluations, which teaches how to write production prompt evaluations. Tool use covers implementing tool use in workflows with Claude.